Mei, a platform lead at a tutoring company, reads a workspace's limits through Terraform and sees far fewer numbers than she expected. She wants the organization's values shown too.

This is the default behaviour of the `anthropic_workspace_rate_limits` data source in the Anthropic Terraform provider (public beta). The `limits` list in each item shows only the limiter types that have a workspace-level override, meaning a value stored for that workspace itself. To see the rest, she sets the optional Boolean `include_inherited` to `true`:

```hcl
data "anthropic_workspace_rate_limits" "tutoring" {
  workspace_id      = var.workspace_id
  include_inherited = true
}
```

The data source then also lists the limiter values the workspace inherits from the organization, including groups with no workspace-level override. Each value is marked by `source`, so Mei can tell overrides from inherited values.